An automatically drafted commit message still needs a check: "Trust the automated message, but verify it's accurate," says the README of Anthropic's Commit Commands Plugin for Claude Code. The same list of best practices asks the developer to look over staged changes before the commit is made, and names routine commits during development as the intended use. All of this guidance concerns the plugin's `/commit` command.